Each Claude Opus 4.x system card below gives detailed documentation of one model version:

- Claude Opus 4.8 System Card: https://www.anthropic.com/claude-opus-4-8-system-card
- Claude Opus 4.7 System Card: https://www.anthropic.com/claude-opus-4-7-system-card
- Claude Opus 4.6 System Card: https://www.anthropic.com/claude-opus-4-6-system-card
- Claude Opus 4.5 System Card: https://www.anthropic.com/claude-opus-4-5-system-card
- Claude Opus 4.1 System Card: https://www.anthropic.com/claude-opus-4-1-system-card

All five are linked from the Model cards page of the Claude Platform documentation.